**Q: Python Agent SDK: how do I check what kind of message I got and print the text and tool names?**

In the Python Claude Agent SDK, import the message classes from `claude_agent_sdk` and test with `isinstance()`. For an `AssistantMessage`, loop over `message.content`: a `TextBlock` exposes `block.text`, and a `ToolUseBlock` exposes the tool's name as `block.name`.

```python
import asyncio
from claude_agent_sdk import query, AssistantMessage, ResultMessage, TextBlock, ToolUseBlock


async def main():
    async for message in query(prompt="Summarize this project"):
        if isinstance(message, AssistantMessage):
            for block in message.content:
                if isinstance(block, TextBlock):
                    print(f"Claude: {block.text}")
                elif isinstance(block, ToolUseBlock):
                    print(f"Tool call: {block.name}")
        if isinstance(message, ResultMessage):
            print(message.subtype)


asyncio.run(main())
```

Each `AssistantMessage` carries one content block. Add `try`/`except` around the loop, because a single-shot `query()` raises after yielding an error result.